Eight characters can stop a deployment. A platform engineer at an online florist wrote a federation rule with the audience `https://api.anthropic.com`, installed the private tool connection on Kubernetes with default chart values, and watched the token exchange fail.

The stack is MCP tunnels on Claude Platform (research preview). Its setup component authenticates to the Tunnels API by exchanging an OIDC JWT through the federation rule, and audience is one of the things that can make the exchange fail. The Helm chart's default audience is `api.anthropic.com`, with no scheme in front, which differs from the florist's rule.

The remedy is to set the chart value `api.wif.audience` to `https://api.anthropic.com` so that it matches the rule. Because the failed setup Job is left behind on Helm, the engineer must delete it before trying the install again.